**Q: I've done SEO reporting for years. Am I right that the Bing Webmaster Tools by Markifact plugin for Claude reports on crawl stats and keywords too, and not only click counts?**

A: That's right. According to its listing in the Claude marketplace, Markifact's Bing Webmaster Tools MCP, the name the listing uses for what carries out the plugin's work, reports on five things: Bing clicks, impressions, positions, crawl stats and keyword research. Clicks are only one item among them. The listing's description of the plugin's bing-webmaster component adds that Bing search performance can be viewed by query, page or day. Reporting sits alongside the plugin's management actions, such as URL and sitemap submission, where the listing says every change waits for the user's approval.